A 7x return on investment (ROI) on the first year of AI spending is the figure that the president of Cox Communications, Mark Greatrex, gave to Anthropic in a Q&A dated June 25, 2026. By his account, much of the cable provider's other discretionary development had been trimmed while AI investment held its pace. He credited the outcome itself: "The belief in AI has remained because of the results."